**Q: I'm building an app on the srt library with a "local servers" toggle for Windows users. When startup fails with the loopback mismatch code, I plan not to call the install broken. Is that the right reading?**

It is. The Anthropic Sandbox Runtime (srt) README advises embedders to treat `wfp_loopback_mismatch` as "the machine is installed the other way", not as a broken install. On Windows (alpha), the error means that the session's `network.allowLocalBinding` value differs from the loopback mode installed for the whole machine. The README also advises that an embedder offering the setting should say, at the place where it offers it, that two applications needing different values cannot share a machine.